# Code review: a Claude Code launch command with the read block

**Change under review.** A team launches Claude Code with sandboxing on. The pull request moves to this command and removes a `blockReadsExemptPaths` entry from `.claude/settings.json`:

```bash
claude --settings '{"permissions":{"blockReadsOutsideWorkingDirectories":true,"blockReadsExemptPaths":["/opt/shared/reference-docs"]}}'
```

**Comment 1: approved placement.** Moving the key was correct. `permissions.blockReadsExemptPaths` (v2.1.315 or later) is Host only, so the project file never applied it; the `--settings` flag does, as do the Agent SDK's `settings` option and `applyFlagSettings()`. The command turns on the block against reads outside the working directories and exempts one folder from it.

**Comment 2: path details.** The value is an array of absolute paths to local files or folders, which this satisfies. If `/opt/shared/reference-docs` is a symlink on anyone's machine, both the link and its target have to be listed.

**Comment 3: where it won't apply.** Please note in the description that the key is ignored with `--restricted`, and in a background session on v2.1.323 or later.

**Comment 4: secrets in git config.** Under the block, Claude Code re-opens global git configuration files to sandboxed commands. Anyone who keeps an `http.extraHeader` token or a similar secret in such a file should add the file's path to `sandbox.filesystem.denyRead`, since a covering `denyRead` entry always overrides the re-open.

**Comment 5: dotfile symlinks.** Expect some git settings to go missing. Files are judged one by one, and a file located where a sandboxed command can write (directly or through a symlink) doesn't get the files it names re-opened. Linux and WSL2 users may also find a symlinked configuration file unreadable at its own path, in which case `git` runs without it.